Structured outputs, strict tools, and the MCP connector each have steps when Messages API code moves to Claude Opus 5.6 from Claude Opus 5.5, 5, 4.8, 4.7, 4.6, 4.5, 4.1, Claude Sonnet 5.5, or Claude Sonnet 5. Remove nonstandard schema keywords, such as `nullable`, from output schemas and strict tools. Handle output that fails your schema if you use either feature. MCP connector users pin their MCP tool lists, which is in beta. Rename any MCP server that the API rejects.